Running a wedding-registry site on her own, Lucia wants Claude to turn a vague request like "we just moved into a small flat" into several different search terms. She is unsure how to word the instruction so that the terms vary and her code can read them.

A usable model is the keyword prompt in the Claude Cookbook recipe "Retrieval-augmented generation using Pinecone" (February 18, 2024, Python, written for the older claude-2.1 model):

```python
def create_keyword_prompt(question):
    return f"""\n\nHuman: Given a question, generate a list of 5 very diverse search keywords that can be used to search for products on Amazon.
The question is: {question}
Output your keywords as a JSON that has one property "keywords" that is a list of strings. Only output valid JSON.\n\nAssistant:{{"""
```

It fixes the count at 5, asks for "very diverse" keywords, and names the target, which is products on Amazon. It also specifies the shape, a single `"keywords"` property holding strings, and says "Only output valid JSON."